**Setting Mobile app restriction for a whole organization**

Mobile app restriction, available on Claude Team and Enterprise plans, is found at Organization settings > Capabilities > Claude mobile apps. Select an option there, then confirm the change if it adds a restriction or makes one stricter. The selection applies to every user in the organization, owners included. Allow up to 15 minutes for it to take effect, and expect that some things already open can continue longer.